**Worked example: an acquired company under Claude Enterprise centralized management**

Suppose a company has set up centralized management, the Claude Enterprise feature that gives a parent organization an admin console at admin.claude.com. The parent organization represents the company across its Claude Enterprise and Claude Platform organizations, and one organization under it belongs to an acquired business that uses a different identity provider.

*Does the acquired business have to switch providers?* It does not. The company can connect more than one identity provider, each with its own single sign-on and directory sync (SCIM) configuration. If the company later moves to a new provider, it can do so one domain at a time.

*Who can give someone a parent role?* A parent organization owner can, because owners manage everything at the parent level, including who holds the owner and admin roles. A parent organization admin manages everything else but cannot change those assignments.

*What stays with the acquired business's organization?* It keeps its own members, roles, and settings, along with organization-level security controls such as IP allowlisting, tenant restrictions, and session duration. An IP allowlist limits access to most Claude products to approved IP addresses, and Enterprise admins can set it up and manage it themselves without going through Anthropic. That self-serve option was announced in beta on November 5, 2026.

*Can parent admins see inside the organization?* A parent role grants no access inside an organization by default. Compliance API keys created at the parent, however, can read data across organizations.